**Fixing AADSTS9010010 when signing in to a remote MCP server**

Sign-in to the company's remote MCP server keeps failing in Claude Desktop, and Tomás, the identity engineer, finds Microsoft Entra ID error AADSTS9010010. The identity provider is rejecting the OAuth `resource` parameter.

Claude Desktop v4.29.0 (2026-10-27) added `omitResource` for this case. It goes inside the `oauth` object of a remote entry in the managed `managedMcpServers` key:

```json
"oauth": {
  "omitResource": true
}
```

That fragment is not enough alone. The entry also needs its client ID, a scope that names the API, and exactly one sign-in server. The sign-in server can be a tenant ID, one authorization server, or an authorization URL together with a token URL. If these conditions aren't met, Claude Desktop does not load the server, so Tomás checks that he hasn't specified two.